An advisor may bring up a CRM note or an outside document partway through data gathering for an estate and tax brief. Before such material is merged in, Claude is instructed to ask the advisor about it just as it would have at the outset, because the check on which system to trust does not happen only once at the beginning. In the estate-and-tax-brief skill of the Claude for Financial Advisors plugin from Anthropic, that question belongs to the Ask-Once, Then Route Convention.